**Q: I've been burned by status reports that get a new link every week. My understanding is that the Project Artifact plugin keeps one URL across updates. Do I have that right?**

Yes, it keeps the same URL. Every status page that the Project Artifact plugin publishes to claude.ai is backed by a per-project config stored on your machine. When you refresh the page, the plugin does three things: it re-gathers the project's live state, redeploys to the same URL, and reports only what changed since the last render.

Your team therefore sees the latest status at a single stable link, and the report you get after each refresh is limited to the differences.